Allowing no more spending per task than a Claude API workload costs today leaves nothing to separate "fastest at today's cost or less" from "fastest within the cost limit", so the same configuration wins twice. The overlap can also happen under a higher limit. Either way it is stated openly. The user further sees which configurations tie with each winner and, if a latency target was set, a verdict on whether each winner reaches it. This is how the two results of a measured latency search are reported.